The change request came back rejected: "No new inbound firewall rules this quarter." A developer at a brewery group had asked for one so that a Claude agent could reach the Model Context Protocol (MCP) server reporting fermentation tank readings, which lives on the plant network.

An MCP tunnel removes the need for that request. A tunnel is a path from Claude to a private MCP server, and its connections are opened from inside the brewery's own network. Since the connections originate on the inside, the firewall needs no inbound rule for Claude to use the tank server.

Because this agent is built with the Messages API, the developer would use MCP tunnels on Claude Platform, which are in research preview and require requesting access. If the brewers wanted the same data in claude.ai instead, the route would be Claude Enterprise, where the Anthropic account team grants access.